When everyone in a company can build prototypes, the result risks becoming piecemeal, because each feature must still fit into one cohesive product. New developers and non-technical employees also need to get up and running quickly. For both needs, the August 20, 2026 article "The Claude Code guide for startups" points to reusable instruction files that capture a team's standards and context. These files are called skills.